Voice mode on Claude Mobile (iOS and Android) starts from the text input field. Open the Claude app on the device and tap the voice mode icon, which is the sound wave symbol next to the microphone icon. Choose a voice to personalize the experience, then start speaking to begin the conversation. Voice mode is a beta feature available on all plans and is built to work best from a phone.